**When to send `accept` for an MCP elicitation (Amazon Bedrock, beta)**

`accept` is one of the answers to an `agent.mcp_elicitation` event in a Managed Agents session on Amazon Bedrock. Signing in at the link does not complete a consent. The browser then returns to the application, which reports that return on a route that AWS defines, using the credentials of whoever is signed in to the application in that browser. Send `accept` after that step, or in the other cases listed for `accept`. Amazon Bedrock can send it too, as the person, but a second answer has no effect, so the application can always send its own.

```json
{
  "type": "user.mcp_elicitation_response",
  "mcp_elicitation_id": "sevt_...",
  "response": {"type": "accept"}
}
```